**Worked example: a conference speaker tracker and what comes after it**

In a Claude Academy example, listed at about 15 minutes, an organizer had invited around 45 speakers to a March conference. Claude searched the organizer's Gmail for confirmations, read each reply for the requested details and structured the answers into a spreadsheet. It reported 38 confirmed speakers across 32 sessions, of which 8 had complex A/V needs, and 11 speakers who still owed bios and headshots.

The tracker had four parts:

- **Speaker Directory:** name, company, session title, time preference and A/V requirements, with bio status shown in green if submitted and yellow if pending.
- **Production Overview:** session counts by time slot, calculated with automatic formulas.
- **Technical Production:** a sheet formatted for the A/V vendor.
- **Materials Tracking:** the speakers who had not yet submitted bios.

Two follow-up requests build on such a tracker. The first requires Google Calendar to be connected. Claude can then create events from the tracker and add them directly to the organizer's Google calendar:

```
Create calendar events for each confirmed speaker session on [conference dates].
Extract the speaker name, session title, and duration from the tracker and
create a basic schedule into my calendar.
```

The second hands Claude the repetitive job of writing similar emails to many people:

```
For the 11 speakers missing bios, write friendly follow-up emails that
reference their specific session topic and deadline.
```

Claude produces the drafts. The organizer reviews, personalizes and sends each one.